The Raw Recording guide in the Zoom plugin (anthropics/knowledge-work-plugins) states that the Zoom SDK has no native support for raw recording on Web. Raw recording is the capture of unprocessed audio and video frames. For browser-based recording, the guide gives two steps: use a third-party browser recording solution, and call the recording API so that the "This meeting is being recorded" notification is triggered. It marks the second step as important for compliance.